A plant nursery's watering scheduler lets Claude call a rainfall lookup, and its shell loop has to decide after each reply what to do next. So far the developer has been guessing from the wording of the answer. The Claude Messages API reports why a reply ended, and tool-use loops read that value, called the stop reason. For a non-streaming cURL call to `claude-opus-5-6`, with the JSON reply saved in `$response`, it is the top-level `stop_reason` field:

```bash
stop_reason=$(echo "$response" | jq -r '.stop_reason')
```

Should the scheduler later set `"stream": true`, the location changes. In the stream of Server-Sent Events, the value arrives inside the `message_delta` event as `delta.stop_reason`, for example `"end_turn"`:

```
event: message_delta
data: {"type":"message_delta","delta":{"stop_reason":"end_turn"},"usage":{"output_tokens":12}}
```

A loop that handles both modes needs both lookups.